**Long pause before the thinking summary on Opus 5.6**

*So I set `display: "summarized"` in the `thinking` parameter of my streaming Messages API request, expecting to watch the reasoning scroll by live. On Claude Opus 5.6 I get a wait, a few empty events, then the summary. Is my connection stalling?*

That pattern is the expected timing. On Claude Opus 5.6 and Claude Sonnet 5.6, the summary arrives after the reasoning has ended, so a pause comes first. Any `thinking_delta` events (the deltas that carry thinking text) sent during that pause are empty. The timing depends on the model: a summary either streams while Claude thinks or follows the reasoning, and these two models do the latter. Have your code accept empty deltas and keep reading the stream.